**Q: Found a prompt injection in a web page my agent fetched at turn 4 of a 20-turn Claude Fable 5.1 conversation. I deleted the injected text. Done?**

Not yet. When you remove injected text, secrets, or personal data from a conversation history, you also remove every thinking block that comes after the first place that content appears. Thinking blocks hold Claude's reasoning from earlier turns, and preserved thinking, which Claude Fable 5.1 has, determines which ones the model can use again. In your case, find where the injected text first shows up in turn 4, then delete all thinking blocks from that point through turn 20. Claude Fable 5.1 then continues the conversation without that reasoning.